Amara runs a service that compiles tour dates and venue details for independent bands. To choose between two Claude models, she drew ten average requests from her logs, saw both models handle them cheaply, and declared a tie. Her sample skipped the sprawling requests, such as a band playing forty small towns.

Those outliers can consume most of a budget even when every one of them succeeds. On one 20-problem run of the WideSearch benchmark, Anthropic found that 43% of the spend went to just two problems, while the cheapest ten together accounted for 10%.

On Claude Platform, the comparison should price the tail of the workload. Amara should pick out the hardest tenth of her requests, run both candidate models on them, and record the cost per completed task. The median request says little about where her money goes.